The `shared/constant` package supplies the types of required one-value fields in v2 of the Claude API Go SDK (API version `2026-10-21`), as it already did for `TextBlockParam.Type`. These fields previously had single-member enums, for example the type `BetaManagedAgentsTextBlockType` with its constant `BetaManagedAgentsTextBlockTypeText`. Almost all are the `Type` field of a struct under `client.Beta`. Optional fields are excluded: `BetaManagedAgentsBashToolConfigParams.Type` retains its enum.

```go
constant.ValueOf[constant.AgentMessage]() // returns the value of a constant type
```